**Q: I've wired up Apple device attestation by hand before and it was a lot of work. How much of that do I write for the Claude API, and who refreshes the token?**

You write none of it. The Claude for Foundation Models Swift package (beta, requiring the OS 27 betas) runs the App Attest flow automatically for iOS and macOS apps. The first time your app uses Claude on a device, three things happen: the app asks Anthropic for a challenge, it attests the device with Apple's `DCAppAttestService`, and it trades the verified attestation for an access token. When a token expires, the package requests a new one by itself, so neither the attestation nor the renewal needs code from you.